Before wiring up a real chat platform, a hobbyist named Colette wants to see Claude's answers leave her test server using nothing but a terminal.

The two-way webhook example for Claude Code channels supports this. A channel is an MCP server that pushes events into a session; the feature is in research preview, and Team and Enterprise organizations must enable it explicitly. In that TypeScript example, run with Bun on port 8788, inbound chat arrives on `POST /`. Outbound replies stream over `GET /events` using Server-Sent Events (SSE). With a session running the channel, she watches replies live in one terminal:

```bash
curl -N localhost:8788/events
```

From another terminal she sends a message:

```bash
curl -X POST localhost:8788 -d "what changed in the last commit?"
```

When Claude calls the `reply` tool, the text appears in the first terminal. A real bridge would POST to the chat platform instead.